**A price-sheet comparison that points the wrong way**

Hana, a procurement analyst at a travel agency, put per-token prices for several Claude models in a spreadsheet and circled the lowest row for the company's itinerary-change agent. The developers are not convinced.

Their doubt matches the advice in the Claude Cookbook guide "Cost Optimization on the Claude API" (August 9, 2026): compare cost per task rather than cost per token. An agent works over several turns, calling tools and reading their results, and each turn is another billed request. A model with a higher sticker price can therefore be the cheaper option if it finishes the job in fewer turns. Hana's team should run the same set of itinerary changes through each candidate model on the Claude API, total the cost of every turn for each task, and compare those per-task figures alongside each model's pass rate.